**Q: New to the email-agent demo here. My handler gets a `context` argument. What can I do with it?**

In the email-agent demo of Anthropic's claude-agent-sdk-demos repository, a listener is a TypeScript script whose handler reacts to email events. The `ListenersManager` class passes that handler a `ListenerContext` with these methods: `notify`, `archiveEmail`, `starEmail`, `unstarEmail`, `markAsRead`, `markAsUnread`, `addLabel(emailId, label)`, `removeLabel(emailId, label)` and `callAgent`.

The email methods take an email ID and forward the call to the method of the same name on the EmailAPI instance injected into `ListenersManager`. For example:

```typescript
await context.addLabel(email.messageId, "meetings");
await context.starEmail(email.messageId);
```

The other two work differently: `notify` sends a message to the notification callback, and `callAgent` asks a Claude model for a structured answer.